**Commit message, annotated: "Show thinking and ask for reflection in the restock agent"**

This change touches a Python SDK agent that calls Claude Opus 5.6 through the Messages API.

*What was already working.* Interleaved thinking, meaning reasoning between one tool call and the next, needed no switch. It belongs to adaptive thinking and the Messages API enables it by default. (Managed Agents has it on at all times, since it sets adaptive thinking for you.)

*Change 1: make the reasoning readable.* The request now sets `display` to `"summarized"`. Here `tools` and `messages` hold the agent's tool definitions and conversation.

```python
response = client.messages.create(
    model="claude-opus-5-6",
    max_tokens=16000,
    thinking={"type": "adaptive", "display": "summarized"},
    tools=tools,
    messages=messages,
)

for block in response.content:
    if block.type == "thinking" and block.thinking:
        print(f"Thinking: {block.thinking}")
```

*Change 2: ask for reflection.* The agent was moving past sales figures too quickly, so the system prompt gains this line:

```text
After each tool result, reflect on what it shows and plan your next step before you act.
```

*Alternative held in reserve.* Higher effort addresses the same symptom. If the prompt line proves insufficient, effort is the next thing to raise.

*Note for reviewers reading logs.* A step with no printed reasoning is not automatically a bug. On Opus 5.6 and the other models with adaptive thinking, Claude frequently goes straight to a call that is obvious.

*Cost impact.* Every additional round of thinking is charged as output, then as input through the rest of that turn. Expect both token counts to reflect this commit.